# How to Try an API Feature in the Claude Console Playground Before Coding

Playground is the tool in Anthropic's Claude Console that was previously called Workbench. It lets a developer try out a model or an API feature before writing any code. The steps below follow a developer who wants to see how web search works through the API.

1. **Open Playground.** In the Claude Console, find the Build section. Playground is listed there.

2. **Start from a template.** Playground includes templates for features like code execution and web search. A developer exploring web search can begin with a template for that feature, and one curious about code execution can do the same.

3. **Run it.** Nothing has to be programmed at this stage, since the purpose of the tool is to allow a trial ahead of any coding.

4. **Read both sides of the exchange.** Every run displays two things. The first is the full SDK request, meaning the call as expressed through a software development kit (SDK). The second is the API response that came back.

5. **Move the result into the application.** Anthropic says that because each run exposes the complete SDK request along with the API response, "what works there carries straight into your code." Once a run gives the result the developer wanted, the displayed request is the thing to bring into the project.

The same sequence applies when the goal is to try a model instead of a feature: open Playground under Build, run a request, and inspect the request and response shown for that run.